A laptop crash ends an overnight tuning session for a Claude-powered translation tool. The developer had planned to save his notes at the finish, so he no longer knows which edits were tried or why.

A hill-climbing loop, which changes an app and reruns a fixed eval in rounds, should write its state after every round. The next session can then read `_state.json` and the `vN/` directories, one per round, and pick up exactly where the interrupted one stopped.

Scores alone may be insufficient. The proposer/analyzer is the component that reads traces and suggests changes. If it runs as its own long-lived session, its working artifacts belong under the flow directory, the loop's working folder, as well. These are the traces and scores it was handed and its rationale for each change. Saving them lets an interrupted loop reconstruct the proposer along with the results.